The Enterprise Frontier Safeguards (EFS) terms, once accepted on Claude Platform, open the beta only to organizations that process no protected health information (PHI). Holding a Business Associate Agreement (BAA) with Anthropic makes no difference to this limit. The customer identifies its PHI-free organizations in the Verification Portal at https://portal.anthropic.com. In most cases, that confirmation is built into the act of creating or linking an organization in the portal.